**`tool_use_id` and `result`: the fields of a tool confirmation**

`tool_use_id` identifies which tool call a `user.tool_confirmation` event answers in Claude Managed Agents (beta), and its value is the event ID of that call. `result` carries the decision, either `"allow"` or `"deny"`. The SDKs spell the ID field differently: `toolUseId` in Java, `toolUseID` in PHP, and `ToolUseID` in C# and Go, where the decision field is `Result`. This Python call denies the tool call whose ID is stored in `event_id`:

```python
client.beta.sessions.events.send(
    session.id,
    events=[
        {
            "type": "user.tool_confirmation",
            "tool_use_id": event_id,
            "result": "deny",
        },
    ],
)
```